Luca runs overnight experiments in a throwaway virtual machine and wants Claude Code to proceed with as little stopping as possible. He also has a rule that blocks one tool, and he wonders whether removing the prompts removes that block.

The `bypassPermissions` permission mode runs everything without asking, with a few exceptions. It is meant for isolated containers and VMs only, so Luca's disposable VM qualifies and his everyday laptop does not. His block survives, because deny rules, the permission rules that block specific tools, also apply in `bypassPermissions`.

For a fully unattended run, he can use:

```bash
claude -p "<prompt>" --dangerously-skip-permissions
```

That setup requires a container, VM, or the sandbox runtime, and on Linux and macOS he runs it as a non-root user. In this `-p` run, the few calls that would still prompt are denied instead.